The `Get*` and `List*` wildcards mark a clean read-only boundary among the IAM actions of Claude Platform on AWS. This works because action names follow the AWS `VerbNoun` convention, as in `ListFiles` or `GetModel`, and the verbs are assigned with discipline. The boundary does include content downloads: `GetFile` authorizes fetching file bytes, `GetSkill` authorizes fetching skill content, and `GetBatchInference` authorizes fetching batch results.